A high school history teacher had AI draft a letter to families about an upcoming field trip. A colleague asks, half joking, who answers for it if the letter turns out to be a poor idea: the teacher or the software?

The 4D Framework for AI Fluency, presented in Claude Academy's AI Fluency for K-12 Educators course, covers this under Diligence, which means taking responsibility for how you use AI. Applied here, the teacher owns the decision to involve AI in the letter and the way he used it. Diligence is paired with Delegation, the competency of deciding which work humans do and which AI does. Together they form the Delegation-Diligence loop, the part of the framework that guides higher-level decisions about when to use AI.